Full control over how much sensitive data and which tools Claude can reach stays with the organization when Claude joins a channel in a team workspace such as Slack. That control comes from a design aimed at organizations, and the account types match: Team and Enterprise. The product built this way, and offered on those two account types, is Claude Tag.